"Neither" is a valid multiagent choice in Claude Managed Agents (beta): no roster of delegates and no dynamic workflows (programs that run many agents in phases). It suits simple or single-step agents, and agents that answer one question at a time when the answer needs no fan-out. There are two exceptions. If such an agent delegates a question's reading to copies of itself, it gets a roster with workflows disabled. If the user asks for a team of helpers or specialists, that team still gets workflows.